"Never use these three sites" is the line a developer added to the prompt of his chess coaching bot, after noticing that some opening guides online were full of errors. The bot sends requests to Claude through the Messages API with web search turned on, and he would rather have a setting than a written instruction.

The setting is a web domain restriction. In the Messages API, it goes on the tool itself: he adds `blocked_domains` to the `web_search` tool in the request, and the tool can never reach those hosts.

```json
"blocked_domains": ["bad-openings.example", "chess-spam.example", "wrong-gambits.example"]
```

Had he wanted the opposite, a short list of trusted chess sites and nothing else, the field would be `allowed_domains`. Both fields also work on the `web_fetch` tool in the request. Web domain restrictions have Available status in the Messages API for all models.